**Q: I'm about to make my MCP client append `offline_access` to its scope list. Any side effects I should test for?**

Test for two things, which SEP-2207 groups under the security consideration "scope injection." The Model Context Protocol (MCP) proposal, created 2026-02-04 and now Final, says that a client adding `offline_access`, the scope that explicitly requests a refresh token, should make sure the addition doesn't interfere with other scope-related logic. The client should also make sure it doesn't create unexpected authorization prompts. Remember the condition for adding it at all: the client MAY do so when it wants a refresh token and the Authorization Server metadata contains `offline_access` in `scopes_supported`. For the authoritative rules, see the current MCP specification, since changes after finalization aren't reflected in the SEP.